**"+ New Project": creating a project in Claude**

The "+ New Project" button starts a new Claude project. It sits in the upper right corner of the Projects page, which opens by hovering over the left side of your account and clicking "Projects," or by going directly to claude.ai/projects. After clicking the button, give the project a name and a description. Team and Enterprise users also choose visibility, and Enterprise organizations may require project tags (beta). When setup is finished, you can start chats with Claude within the project.